**Q: One request in my Claude review queue is tagged "Possible duplicate." Am I blocked from approving it? And does the submitter know?**

Neither. In a Claude Team or Enterprise organization, the **Possible duplicate** tag appears on the "Requests" tab of Organization settings > Plugins & skills when a submission looks like a skill or plugin your organization already has. It's a note for reviewers and doesn't stop approval. The person who submitted the item doesn't see it.

Open the request to see up to three possible matches, each with a reason and a link. The check needs no setup. It doesn't run for organizations with HIPAA, zero data retention, FERPA, or customer-managed keys.